Marcus, a technical writer, pastes a report into a chat window, asks for a fix, then copies the answer back into the file by hand. He wonders what the smallest set of abilities is that would let Claude look at a document and change it.

The CLI chatbot project in the Claude Academy course "Claude with Google Cloud's Vertex AI" uses two. Its MCP server, the component that provides tools under the open standard MCP, exposes exactly these to Claude:

1. A tool that reads a document's contents.
2. A tool that updates a document's contents.

The first stands in for his pasting and the second for his copying back. The project's documents, such as `report.txt` and `spec.md`, are stored in memory, and the server capabilities are added to the `cli_project.zip` starter in later lessons of the course.